Having copied a long secret string from the Claude Console, the developer of a laundromat machine-status bot searches his compose file for a place to paste it and finds no placeholder.

None is needed. The string is the tunnel token for MCP tunnels on Claude Platform, a research preview (request access to try it) that connects Claude to a private MCP server. It appears as **Token** in the tunnel's **Connection** section. In the quickstart's `docker-compose.yaml`, the `cloudflared` service lists only the variable's name:

```yaml
environment:
  - TUNNEL_TOKEN
```

The value is set in the shell instead. On macOS or Linux:

```bash
export TUNNEL_TOKEN='eyJ...'
```

In Windows PowerShell:

```powershell
$env:TUNNEL_TOKEN  = "eyJ..."
```

He sets the variable, leaves the compose file without the token's value, and then runs `docker compose up -d` from that shell.